**Q: I'm new to Tribe AI's Brand Voice plugin. Our brand material is spread across Notion, Slack and years of recorded sales calls. How do I get Claude Cowork to pull it together?**

Run the Brand Discovery command, either alone or followed by a company name:

```
/brand-voice:discover-brand
/brand-voice:discover-brand Acme Corp
```

It searches connected platforms such as Notion, Confluence, Google Drive, Gong and Slack, looking at style guides, pitch decks, email templates, transcripts and design systems. From those it distills the strongest brand signals into what the README calls "a single, current source of truth." The README says the result is grounded in how the company's best people actually communicate, and not only in what a style guide from three years ago says they should do.